**Why a stripped-down session can't hand off its key**

Hannah writes automation scripts and launches Claude Code with the `--bare` flag and an API key. Partway through a task she tries to start a background session from there, and Claude Code responds:

```
a background session started from here isn't --bare, so it can't use this session's API key
```

The message concerns bare mode, the mode that `--bare` refers to. It explains the obstacle in two linked parts. A background session launched from her current session would not itself be `--bare`, and because of that it could not use the API key that the current session is using. The message blames this mismatch in mode, so bare mode is the Claude Code topic Hannah should look up to understand the limit.